**Claude API: endpoint for fetching one workspace member?**

The operation is Get Workspace Member, and it retrieves a single member with a GET request:

```
GET /v1/organizations/workspaces/{workspace_id}/members/{user_id}
```

Two values go into the path. `{workspace_id}` is the ID of the Workspace, and `{user_id}` is the ID of the User whose membership you want to read. Without the final `/{user_id}` segment, the GET request becomes List Workspace Members. The Claude API also uses this per-member path for two other operations: POST calls Update Workspace Member, and DELETE calls Delete Workspace Member.